**Two teams, two deployment tools, one shared check**

One group installs its Claude Enterprise MCP tunnel with Helm while another uses Docker Compose, and they want to know which instructions they can share. One task works the same way for both groups, and both must finish it before they deploy anything. That common task is to verify the release of the tunnel stack.